Claude for Manufacturing's daily-production-report skill builds its floor view, a schematic of the plant's machines, from a floor plan supplied as a PDF or image. DWG and other CAD files are not accepted as input, so the skill tells Claude to ask for a PDF or image export instead. Each saved layout holds one floor. When a drawing shows several floors, setup proceeds one floor at a time, and only the main floor is supported.